Ben, a retired engineer, has decided to close his personal Claude account. A friend told him not to bother saving anything first, because Anthropic emails a copy of the data when an account closes. Ben's most useful conversations, about restoring a sailboat, are from recent weeks.

Anthropic does email a data export when a personal Claude account closes, but that export may be missing some newer chats or their messages. Ben's recent sailboat conversations could be among the gaps.

The recommended order is to export first and close afterward. While the account is still open, Ben goes to Settings > Privacy on the Claude web app or Claude Desktop, clicks "Export data", and downloads the file from the emailed link before the account closes.